Getting system access, provisioning environments, and passing security and architecture reviews can take longer than building an AI agent, and these tasks often wait on other teams. For that reason Anthropic's forward deployed engineers suggest kicking them off on the first day of a project. In their experience the readiness checklist, which tests whether a use case is ready to build, holds most of the schedule risk. The advice appears in "How Anthropic's engineers turn ideas into AI agents," Abby Sticha's Notes from the Field article of December 7, 2026.